Files that nobody on the team uploaded keep turning up under `inventory/` in the storage bucket of a translation agency whose portal runs on Claude. A developer wants to know who is allowed to put them there.

They are Amazon S3 inventory reports. The Enterprise Frontier Safeguards (EFS) CloudFormation template for a customer-held bucket configures daily inventories, and the bucket policy statement `S3DeliversInventoryReports` permits their delivery. It allows the `s3.amazonaws.com` service to call `s3:PutObject` under `inventory/*` and `safeguards-data/inventory/*`, and only when three conditions hold:

```yaml
Condition:
  StringEquals:
    aws:SourceAccount:
      Ref: AWS::AccountId
    s3:x-amz-acl: bucket-owner-full-control
  ArnLike:
    aws:SourceArn: {"Fn::Sub": "${RetentionBucket.Arn}"}
```

The source account must be the bucket's own AWS account, the source ARN must be the bucket itself, and the ACL value must be `bucket-owner-full-control`. The developer has nothing to clear by hand: the template's lifecycle rules expire objects in both folders after 14 days.